**`BaseAgentConfig`: fields that are prompt bytes**

`BaseAgentConfig`, defined in `commerce_common/config.py` in Anthropic's commerce-agents repository, has five fields that count as prompt bytes, meaning they render into the static system text or the tool list:

```
brand_name
assistant_name
brand_voice
enable_web_search
close_on_presentation
```

The commerce-prompt-caching skill notes that changing a prompt-byte field is a redeploy and causes a prompt cache miss on the next request.